**Q: My nightly C# job will use both Claude's Batch API and its Files API. Are their types laid out the same way, side by side under `Anthropic.Models`?**

Their placement differs in the Anthropic C# SDK. The Files API gets a namespace of its own directly under `Anthropic.Models`, named `Anthropic.Models.Files`, and its types are the ones used with `client.Files`. The Batch API's types are one level deeper, nested beneath the Messages namespace as `Anthropic.Models.Messages.Batches`.

Your job would import them like this:

```csharp
using Anthropic.Models.Files;
using Anthropic.Models.Messages.Batches;
```

The part that is easy to drop is `.Messages.` in the second line. Files has no such segment, and Batches does.